**Waiting up to 15 minutes after a Google Cloud policy edit for EFS**

A change to a Google Cloud organization policy may need as long as 15 minutes before it is in force, which is worth planning for when you prepare a project for customer-owned storage in Enterprise Frontier Safeguards (beta). The edit allows Anthropic's service accounts and the project's Cloud Storage service agent, and it has to be made in each constraint that applies to the project. Every address is written with `serviceAccount:` at the start. The constraint that accepts accounts one by one, and should receive all of them, is `constraints/iam.managed.allowedPolicyMembers`.